The Alpha Vantage MCP Server, listed in the Claude marketplace, supplies forex and currency exchange rates as well as global commodity prices. The commodities it names are gold, silver, oil, natural gas and agricultural goods. Its tool list includes `ALL_COMMODITIES`, `ALUMINUM`, `BRENT`, `COFFEE`, `COPPER` and `CORN`.